Migration from Claude Models on Google Cloud (Google managed) to Claude Models on Google Cloud (Anthropic managed) has six steps:

1. Complete account setup.
2. Grant `roles/claude.user` to each identity that calls the new offering, and set your project and workspace ID as environment variables.
3. Install the SDK package that provides the new client.
4. Replace the import and the client in your code.
5. Check model IDs and features.
6. Run a test request, then run your own code.